A question worded "show contents in Zoom App via Meeting SDK" names two different Zoom surfaces at once, since Zoom Apps run inside the Zoom client and the Meeting SDK embeds meetings in an app outside it. The first step in that case is to find out whether the person wants the experience inside Zoom or embedded in their product. That instruction to Claude comes from the `zoom-apps-sdk` skill of the partner-built Zoom plugin in Anthropic's knowledge-work-plugins repository.